**Q: RTMS video frames come through as raw images, don't they? I was planning to feed them straight into face detection.**

They don't, going by the Zoom plugin in Anthropic's knowledge-work-plugins repository. In its video example for Zoom RTMS (Realtime Media Streams), frames arrive H.264-encoded as base64 data. You must decode them first, which requires ffmpeg or similar, and only then run AI processing such as face detection or emotion analysis. The message also carries `width`, `height` and `timestamp`, which the example passes along with the decoded frame.

```javascript
function processVideo(message) {
  const videoFrame = Buffer.from(message.data, 'base64');

  // Decode H.264 frame (requires ffmpeg or similar)
  const decodedFrame = h264Decoder.decode(videoFrame);

  aiProcessor.analyzeFrame(decodedFrame, {
    width: message.width,
    height: message.height,
    timestamp: message.timestamp
  });
}
```